# Cleanup code that could pull the browser out from under a running action

A nightly job has Claude collect bus-schedule changes from transit websites. In code review, someone notices that the cleanup method kills the browser on its first line, when an action might still be in progress.

The order should be reversed. In the browser toolset for Claude's browser use tool (beta, Anthropic Python and TypeScript SDKs), a driver that subclasses `BetaAbstractBrowserToolset20260801` and overrides `close()` calls the parent's `close()` first, so that no call is still using the browser. Only afterwards does it close `backend`, its own browser wrapper, and only if that isn't closed already.

```python
def close(self) -> None:
    super().close()
    if not self.backend.closed:
        self.backend.close()
```

TypeScript awaits the parent call:

```typescript
override async close(): Promise<void> {
  await super.close();
  if (!this.backend.closed) {
    await this.backend.close();
  }
}
```